Claude Sonnet 4.6 is a Claude model launched on February 17, 2026. Anthropic positioned it as a balanced model that combines speed and intelligence for everyday tasks. It delivers improved agentic search performance and consumes fewer tokens while doing so. Sonnet 4.6 supports extended thinking as well as a 1M token context window, and that larger window was in beta when the model launched.